A plugin marketplace can be declared in Claude Code settings under `extraKnownMarketplaces` without ever having been fetched to disk. Claude Code fixes this after session start, working in the background: it clones the marketplace and can also download enabled plugins that are still uncached. A plugin reload comes next if the session is an interactive one. The condition that triggers the clone is a declared marketplace being absent from `~/.claude/plugins/known_marketplaces.json`.